One yes-or-no answer settles whether your AWS organization's policies must change: are AWS STS actions denied to outside principals by a resource control policy (RCP)? A "no" sends you straight on to creating the bucket and KMS key. A "yes" means AWS will refuse to let Anthropic assume the IAM roles you create, and a trust policy can't override that refusal. The remedy is an exception for account `804820989669`, the policy update that begins EFS customer-owned storage setup on Amazon S3 (Enterprise Frontier Safeguards, in beta).